**Briefing: Zoom user accounts in the Zoom plugin's provisioning guide**

The partner-built Zoom plugin, kept in the anthropics/knowledge-work-plugins GitHub repository, is a Claude plugin for planning, building and debugging Zoom integrations. Its guide "User and Meeting Creation Chain" describes how to create a user account and then schedule a meeting for it. Three points about the accounts themselves are summarized here.

**Types and hosting.** Each Zoom user type has a numeric value. Licensed users (value 2) hold a paid license, and On-prem users (value 3) belong to an on-premise deployment. The guide marks both as able to host. Basic users (value 1) are free users with limited hosting. The type named None (value 99) carries no license and cannot host at all.

**Duplicate emails.** When a creation request returns 409 Conflict, the guide's explanation is that a user with that email already exists. It offers two ways forward: work with the existing user, or submit a different email.

**Deletion.** To remove a user, the guide sends an HTTP DELETE request to the user's URL under `https://api.zoom.us/v2/users/`, adding the query parameter `action=delete`. The request is authorized with a bearer access token. The helper function reads:

```javascript
async function deleteUser(userId, accessToken) {
  await axios.delete(
    `https://api.zoom.us/v2/users/${userId}?action=delete`,
    {
      headers: { 'Authorization': `Bearer ${accessToken}` }
    }
  );
}
```

The guide uses this helper for rollback, that is, for deleting a user it has just created when meeting creation fails afterward. Rollback logic of this kind appears among its best practices as a way to clean up if later steps fail.